**Decision guide: does the Qodo plugin fit a team's workflow?**

Qodo is listed in the Claude plugin marketplace as a way to bring Qodo's codebase intelligence, coding standards, and code review into a coding agent. Four questions help a team judge the fit.

*Does the team work in Claude Code?* The listing describes the plugin as bringing shift-left code review, meaning review moved earlier in development, directly into the Claude Code workflow.

*At which points does the team want help?* The plugin connects to Qodo's AI-powered code quality platform at two points. Before code is written or refactored, it retrieves the coding rules that are relevant. When a pull request (PR) has review feedback, it lets the developer resolve that feedback without leaving the agent session. The listing claims that the plugin enforces an organization's coding standards consistently across its entire development lifecycle.

*Which code review platform does the team use?* PR feedback is handled by a skill named qodo-pr-resolver, which supports GitHub, GitLab, Bitbucket, Azure DevOps, and Gerrit. A team can check its own platform against those five names.

*Is a Qodo API key available?* The plugin requires one. Keys are obtained at app.qodo.ai, and the key has to be configured in `~/.qodo/config.json`.